**Confirming that a transparency log checkpoint is both genuine and yours**

Two separate questions apply to every checkpoint (signed statement of log state) from the beta Access Transparency transparency log in Anthropic's Compliance API. Did Anthropic's transparency log service issue it? A valid signature from a key whose fingerprint Anthropic has published answers yes. Does it describe this organization's log? The signature's validity alone does not settle that. The verifier builds `axt.anthropic.com/<organization UUID>` itself, without reading it from an API response, and checks that string against the first line of the signed body, which is the origin line.